**Cancellation signals and custom headers for the TypeScript tool runner**

Code that has to hand an `AbortSignal` to the tool runner in Anthropic's TypeScript SDK depends on release 0.84.0 (2026-04-07), where that support was introduced. Setting custom headers goes back further, to release 0.64.0 (2025-09-26). Both capabilities were extensions of the `toolRunner` helpers, which `anthropic-sdk-typescript` had first shipped nine days before the header change, in release 0.63.0 (2025-09-17).